**Questions and answers on the Claude Partner Network and certification**

*When did the Claude Partner Network begin, and why?*
Anthropic launched it in March 2026, together with a $100 million investment, in support of its stated goal of being the leader of AI enablement. A Services Track followed in June 2026 to help enterprise buyers identify the right firms to put Claude to work in their business.

*What does joining cost?*
Membership is free. Firms join and register practitioners at claude.com/partners. Members have access to Claude certification exams, and preparation courses for each credential are in Anthropic Partner Academy.

*How many people had been certified or trained?*
As Anthropic reported on July 23, 2026, certification had reached more than 36,000 consultants across more than 1,300 organizations since March. The training figure was separate and larger: over 400,000 people had completed Claude training that year through Anthropic Partner Academy, the free training platform for partners.

*Which firms committed to the largest cohorts?*
The Global Premier partners did, according to that July announcement. Accenture led with 50,000 professionals across foundational, technical and specialized tracks, and PwC followed with 30,000. Capgemini, DXC and UST each named 20,000, while Deloitte and KPMG each named 15,000. Cognizant (developers and engineers), Infosys and TCS each named 10,000.

*What argument was made for building this workforce?*
Steve Corfield, head of global business development and partnerships, said in the announcement that having enough skilled people to apply Claude to their hardest problems would mark the companies that pull ahead over the next twelve months. In his view, a trained, trusted workforce has carried every major technology shift, and AI is no different.